**Q: Writing imports by hand without an IDE. For Claude Managed Agents in Java, can I assume every class with "Agent" in its name lives in one package?**

That assumption breaks on `BetaManagedAgentsAgentParams`. Despite the name, it belongs to `com.anthropic.models.beta.sessions`, next to `SessionCreateParams`; a session uses it to reference an existing agent by ID and version. The classes that define the agent and its toolset come from `com.anthropic.models.beta.agents`:

```java
import com.anthropic.models.beta.agents.AgentCreateParams;
import com.anthropic.models.beta.agents.BetaManagedAgentsAgentToolset20260401Params;
import com.anthropic.models.beta.agents.BetaManagedAgentsAgentToolsetDefaultConfigParams;
import com.anthropic.models.beta.sessions.BetaManagedAgentsAgentParams;
import com.anthropic.models.beta.sessions.SessionCreateParams;
```

The first three feed `client.beta().agents().create(...)`, and the last two feed `client.beta().sessions().create(...)`.